"Extended thinking" and "Extended thinking with tool use" are two Claude Cookbook recipes by Alex Albert, both dated February 2025. The first uses Claude's extended thinking for transparent step-by-step reasoning and includes budget management; it is tagged Thinking. The second combines extended thinking with tools to give transparent reasoning during multi-step workflows; it is tagged Thinking and Tools.